**Q: I run a small design studio with six people. Should I buy the Claude Ultra plan so we can all use Claude together?**

The Ultra plan isn't the one built for that. Claude Ultra is a paid plan for individual consumers, meaning one person subscribing for their own use of Claude. When an organization wants to use Claude with a team, Anthropic points it to the Team and Enterprise plans instead. For a studio of six people working together, start by comparing Team and Enterprise. Ultra makes sense when you are choosing a subscription for yourself and want higher usage: it includes 10 times the Pro plan's usage every week.